**404 Not found in Claude for M365**

404 Not found means that the Claude for M365 Office add-in, connected through a third-party platform, could not reach the expected API path. For an LLM gateway such as LiteLLM, verify that the URL field holds the base URL only:

```
https://litellm.example.com:4000
```

The path `/v1/messages` must not be included in that field.